Tobias, a freelance illustrator, wants help making sense of his cholesterol results. Before connecting anything, he asks who determines what the assistant gets to see, and whether he can change his mind next month.

According to the athenahealth (beta) listing on the Claude marketplace, that choice belongs to him. The listing describes the athenaPatient MCP connector, which links Claude to an athenahealth medical record, and states: "You decide what information Claude can access, and you can update or revoke that permission at any time."

This gives Tobias three controls. He picks the information Claude may reach, he can update that permission when his questions change, and he can revoke it altogether. Because updating and revoking are available at any time, the decision he makes when first linking his athenahealth record is not permanent.